**Q: I'm building an agent with the Claude Agent SDK and want Claude to look things up in our inventory database. Is there a way to hand it my own functions?**

Yes, that is what custom tools are for. A custom tool in the Claude Agent SDK is a function you write that Claude can call in the middle of a conversation. The SDK exposes these functions through its in-process MCP server, which lives inside your application. With that mechanism you can connect Claude to a database like your inventory system, to external APIs, to domain-specific logic, or to any other capability your application needs. You define a tool with `@tool` in Python or `tool()` in TypeScript, then wrap it in the server and pass that server to `query()`.